**I called `params.toBuilder().maxTokens(2048L).build()`, but `params` still has 1024. Bug in the Anthropic Java SDK?**

That's the intended behavior. Request and response objects have no setters, and changing a builder doesn't alter an object that was already built. `toBuilder()` converts the instance back into a builder so that you can make a modified copy, and you have to keep the result:

```java
MessageCreateParams params = MessageCreateParams.builder()
    .maxTokens(1024L)
    .addUserMessage("Hello, Claude")
    .model(Model.CLAUDE_OPUS_5_6)
    .build();

MessageCreateParams modified = params.toBuilder()
    .maxTokens(2048L)
    .build();
```

Send `modified` for the higher limit, while `params` retains its original values. Most request and response classes have `toBuilder()`, but unions (such as `ContentBlockParam`) and enum-like classes (such as `Model`) don't.